**Direct calls work after the upgrade, but something in the middle breaks**

Requests can succeed against the Claude API while a component between your code and the API no longer finds the key. The Claude API accepts both credential headers, so look at the parts that depend on the old one. Anthropic SDK and `ant` CLI releases for API version `2026-10-21` stopped sending `X-Api-Key: <key>` (Foundry clients aside). Search gateways, proxies, middleware, log filters, and test stubs for that header name, and switch each one to the new form, `Authorization: Bearer <key>`.